**Half of our project lives in Slack and Google Drive, and we also have an in-house tool that isn't on the life sciences list. Are we stuck with only the scientific connectors?**

You are not limited to them. Alongside the Claude for Life Sciences connectors, Claude includes connectors to workplace and productivity platforms, among them Microsoft 365, Gmail, Google Drive, Box, Databricks and Slack, plus many more. That covers your Slack and Google Drive material. For the in-house tool, look at custom connectors, which you can add to link Claude directly to the tools and data sources that matter most to your workflows.